# Lookup card: four Claude API messages about turned-off thinking

Each message below arrives in a 400 `invalid_request_error` response from the Claude API. Words in braces are placeholders. "Thinking off" means a `thinking` type of `"disabled"` or, on Claude Sonnet 5.5, `"between_tools"`. Adaptive thinking means no `thinking` field or `{"type": "adaptive"}`.

**If the message mentions extra inputs**

```text
thinking.{type}.{field}: Extra inputs are not permitted
```

One of `display`, `budget_tokens`, or `block_binding` was sent beside `"disabled"` or `"between_tools"`. Strip the object down to `type`.

**If it begins with a message position**

```text
messages.{i}: output_config.effort '{level}' differs from the '{current}' in effect before it; effort cannot change when thinking is disabled on this model. Use effort '{current}', or enable thinking.
```

Look at the message named by `messages.{i}`. Its per-message effort change selected a different level with thinking off. Remove the change or use adaptive thinking.

**If it names an unsupported effort level**

```text
output_config.effort '{level}' is not supported when thinking is disabled on this model. Use effort 'high' or below, or enable thinking.
```

The level was `xhigh` or `max`, thinking was off, and the model was Claude Opus 5, Claude Sonnet 5.5, or Claude Haiku 5.5. Lower effort to `high` or use adaptive thinking.

**If it describes an adaptive default**

```text
"thinking.type.disabled" is not supported for this model. Thinking defaults to adaptive mode when not specified; use "thinking.type.enabled" with "budget_tokens" for extended thinking.
```

This wording comes from Claude Mythos Preview, which always thinks and so refuses `"disabled"`. Omit `thinking` and lower effort.